Kwame's team runs Claude Code through Amazon Bedrock. Late in a long session he sees a message that matches nothing his friends at other companies describe:

```text
Input is too long for requested model.
```

This is Bedrock's wording for the condition otherwise reported as `Prompt is too long`: the conversation plus attached files exceeds the model's context window. Claude Code handles both the same way, so `/compact` (summarize earlier turns) or `/clear` (start fresh) is the remedy, and auto-compact, which is on by default, normally prevents it.

The version matters. Before v2.1.217, Claude Code didn't recognize the Bedrock wording, so auto-compact never triggered on it and `/compact` failed with the same error. If Kwame finds that compaction never starts and the manual command just repeats the message, he should check whether he is on a version older than v2.1.217.